**Shouldn't every scheduled run have a rubric?**

*My understanding was that outcomes are always the better choice. My hourly Claude Managed Agents job closes stale tickets and escalates urgent ones.*

Not for that job. An outcome (`user.define_outcome`) relies on a grader scoring an artifact, and a run that files, escalates or closes tickets changes records in outside systems without leaving one. Start it with `user.message`:

```json
"initial_events": [
  {"type": "user.message", "content": [{"type": "text", "text": "Close stale tickets and escalate urgent ones."}]}
]
```

In Managed Agents scheduled deployments (beta, `managed-agents-2026-04-01`), `user.message` also fits runs that are conversational or have no checkable output. A run that produces a report, a dataset or a PR keeps its outcome, even if it then emails or posts it.